Event deltas in Claude Managed Agents are live previews of the agent's response text. They arrive on the session event stream, and they arrive while the model is still generating that text. An application that reads the stream can use them to see a reply taking shape before generation has finished.